**Claude apps gateway: where inference data goes**

Claude apps gateway carries inference data, meaning prompts and completions, along the path Claude Code CLI → gateway → your upstream. An upstream is a destination that you configure for model requests. Whether the data reaches Anthropic depends on which upstreams you configure. Anthropic processes requests sent to these four:

- Claude API
- Claude Platform on AWS
- Claude Models on Google Cloud (Anthropic managed)
- Microsoft Foundry

On Google Cloud's Agent Platform, some Claude models also require sharing prompts and responses with Anthropic.